**I was hoping to push an update to everyone in a meeting by calling the Zoom Apps SDK's `postMessage()`. Will every participant receive it?**

They won't. Messages sent with `postMessage()` between Zoom App instances are one-to-one and are not broadcast to all meeting participants. The app communication example in the Zoom plugin's zoom-apps-sdk skill, found in Anthropic's knowledge-work-plugins repository, states this in its important notes. That example uses `postMessage()` to pass data between the app's two instances, the main client instance (`inMainClient`) and the meeting instance (`inMeeting`), such as sending settings from one to the other.